Which app version you need for the renamed-folder prompt depends on who hosts the session. The prompt is the question Claude Desktop asks, on macOS 14 or later, about keeping a connected folder attached after it has been renamed or moved. If your organization runs sessions on its own servers, version 6.6395.0 isn't enough and a newer release is required. If the cloud session is hosted by Anthropic, the minimum is Claude Desktop 6.6395.0.